**`intake-form.md` and `geometry-estimate.md`**

`intake-form.md` and `geometry-estimate.md` are two handoff contracts (definitions of the data one skill passes to another) that the `quote-build` skill consumes in Chain 1 of the Claude for Manufacturing plugin. `customer-inquiry-intake` emits the intake form. The geometry estimate comes from the design step of `rfq-to-quote`, or from an estimator by hand. Dated 2026-10-13, the geometry estimate was the seventh contract and the first emitted by a chain skill rather than an atomic one, because the design step that produces it belongs to Chain 1 itself.